**My tools are defined. How do I start the runner and get the answer?**

*Using the Claude TypeScript SDK's tool runner for the first time. What kicks it off, and what comes back?*

Call `client.beta.messages.toolRunner()` on your SDK client, then await what it returns. The tool runner is in beta and handles the loop of tool calls and results internally. Its `betaZodTool()` helper needs Zod 3.25.0 or later.

```typescript
import { betaZodTool } from "@anthropic-ai/sdk/helpers/beta/zod";
import { z } from "zod";

const inputSchema = z.object({
  city: z.string().describe("The city to check"),
});

const weatherTool = betaZodTool({
  name: "get_weather",
  description: "Get today's current weather for a city.",
  inputSchema,
  run: async ({ city }) => `${city} today: 34F, snow flurries`,
});

const forecastTool = betaZodTool({
  name: "get_forecast",
  description: "Get the weather forecast for the next few days for a city.",
  inputSchema,
  run: async ({ city }) => `${city}, next three days: 38F, 45F, and 52F, sunny`,
});

const runner = client.beta.messages.toolRunner({
  model: "claude-sonnet-5",
  max_tokens: 1024,
  messages: [
    {
      role: "user",
      content:
        "I'm packing for a three-day trip to Denver. What's the weather today and over the next few days?",
    },
  ],
  tools: [weatherTool, forecastTool],
});

const finalMessage = await runner;
for (const block of finalMessage.content) {
  if (block.type === "text") console.log(block.text);
}
```

Awaiting `runner` yields the final message once every tool call has settled, and its `text` blocks hold the answer.